# Compared: a checklist and a template in an Agent Skill

An Agent Skill gives Claude instructions through a `SKILL.md` file. How specific they should be follows from the task's fragility and variability, a choice known as the *degree of freedom*. Two sections show the looser settings side by side.

**Section A: high freedom**

```markdown
## Code review process

1. Analyze the code structure and organization
2. Check for potential bugs or edge cases
3. Suggest improvements for readability and maintainability
4. Verify adherence to project conventions
```

**Section B: medium freedom**

````markdown
## Generate report

Use this template and customize as needed:

```python
def generate_report(data, format="markdown", include_charts=True):
    # Process data
    # Generate output in specified format
    # Optionally include visualizations
```
````

| | A: code review | B: report |
|---|---|---|
| Form | Text-based instructions | Pseudocode or a script with parameters |
| Valid routes | Multiple approaches | A preferred pattern, some variation acceptable |
| What shapes the work | Context and heuristics | Configuration |

Reviewing code is like crossing an open field with no hazards. Many paths reach the goal, so Section A points in a general direction and trusts Claude to choose the route. Section B fixes more: a Python function signature with `format` and `include_charts` parameters, and comments standing in for each stage.

Neither style suits an operation that is fragile and error-prone. That case calls for the third setting, low freedom, written as a specific script with few or no parameters.